**Q: Bedrock mantle: can I pass an image as a link, or upload a document once and reference it?**

Neither works there. Claude in Amazon Bedrock, which serves the Messages API on the `bedrock-mantle` endpoint, lacks two kinds of input source. The first is URL sources, and the gap applies to both images and documents. The second is the Files API.

If you are porting code from the Claude API to `bedrock-mantle`, search it for image or document inputs that point to a URL and for any use of the Files API. Those parts need to change before the application can run against Claude in Amazon Bedrock.